`xhigh` effort, combined with adaptive thinking, gives Claude Sonnet 5.5 its best accuracy on JSON reasoning tasks that use structured outputs, the Claude API feature returning schema-matching JSON. These are tasks with a few steps of working out, such as ranking items or applying a rule. The result holds even when the system prompt has no line asking the model to think first. The tradeoff is higher output token use than at `high`.